The Google Workspace connectors in Claude are used by asking a question that needs access to Gmail, Google Calendar, or Google Drive. Claude automatically detects which tools it needs and uses them to respond. Its response includes citations that show which emails, calendar events, or documents served as sources, with links to the originals when links are available. The user can ask follow-up questions to dig deeper into any cited source.